**Q: What does the write-up of an already marketed rival have to contain in an asset-comps competitive map?**

For a marketed competitor at Level 1 or 2 of the workflow's competitor levels, the asset-comps synthesis phase in anthropics/life-sciences asks for one paragraph of 3-6 sentences covering five things. Mechanism takes one sentence. Efficacy comes with specific numbers, and safety comes with incidence rates. Limitations say who can't use the drug and where it falls short. Positioning says when physicians use it. Two qualifications apply: figures already in the drug's table row aren't repeated in the paragraph, and minor standard-of-care drugs get a short bullet in place of the paragraph.